A setup token paired with a connect token is a set of credentials that breaks the protection of a Claude Enterprise MCP tunnel. An attacker with both can add a certificate authority (CA) of their own, operate a proxy that Anthropic trusts, and read your requests along with OAuth tokens. The TLS session between Anthropic and the proxy doesn't stop that impersonation. Revoke the setup token after setup, whether you installed on Helm or on Docker Compose.